**Can I replace a built-in card in anthropics/commerce-agents by giving my extension the same name, say `present_products`? And does an extension touch prompt caching?**

Reusing the name does not work. `build_tools` rejects a `PresentationExtension` (a custom UI component added for a vertical) whose name collides with a built-in presentation component, so an extension called `present_products` on the shopping agent would be refused. Give it a name of its own. As for caching, the extension's bytes join the cached tool list, alongside the built-in tools. The commerce-builder plugin covers that topic in a separate skill, commerce-prompt-caching.